**Checking compaction and context management support**

A developer planning to send the top-level `compaction` parameter with a `compaction.type` of `summarize` needs a different check from one planning to use the `compact_20260112`, `clear_tool_uses_20250919` or `clear_thinking_20251015` strategies. The Claude API's beta `GET /v1/models` response keeps the two apart for each model. Server-side compaction and its accepted types are found in `capabilities.compaction`, which can be `null`, while the three strategies are listed under `capabilities.context_management`.